**Message threads keep one model**

A message thread, the Claude API beta feature enabled by the `message-threads-2026-08-12` header, keeps a conversation on the server and stays with a single model. This affects server-side fallback, where a different model can answer a request. When a fallback model writes a turn, the API delivers the response normally but doesn't store that turn. As a result, the response's `id` can't serve as `previous_message_id` in a continue request.